`JsonValue`, `JsonField` and `JsonSchemaLocalValidation` are imported straight from `com.anthropic.core` in the Claude API Java SDK. `StreamResponse` belongs to the same family of core types but has a longer path that adds an `http` segment: its full name is `com.anthropic.core.http.StreamResponse`. None of the four is found under the `com.anthropic.models` packages.

```java
import com.anthropic.core.JsonField;
import com.anthropic.core.JsonSchemaLocalValidation;
import com.anthropic.core.JsonValue;
import com.anthropic.core.http.StreamResponse;
```